Controlling all outbound connections in self-hosted Claude Managed Agents means handling three components separately. Network access granted to a container, VM, or other sandbox sets the reach of the workers that run agent tools there. A host list that you supply governs the optional component that sends stored credential values to those hosts, the egress gateway. A defined set of destinations bounds only the remaining component, the server.